**Pointing each user at their own workspace or tenant**

When one Claude Code plugin serves users in different workspaces or tenants, the choice can come from each user's shell. A user runs commands like these:

```bash
export WORKSPACE_ID="my-workspace-123"
export TENANT_ID="my-company"
```

The Model Context Protocol (MCP) server configuration can read such a value in two ways. It can send a header, `"X-Workspace-ID": "${WORKSPACE_ID}"`, together with the Bearer token, or it can build the address from the variable:

```json
{
  "api": {
    "type": "http",
    "url": "https://${TENANT_ID}.api.example.com/mcp"
  }
}
```

Both approaches are the Multi-Tenancy Patterns of the plugin-dev MCP authentication reference.